SurveyMonkey appears in the Claude marketplace, at claude.com/marketplace/plugins/surveymonkey, as an integration summarized by the line "Design surveys, collect responses, and analyze results." According to its listing, users can build surveys, analyze responses and uncover trends in SurveyMonkey right from Claude. The listing also says the integration lets users turn feedback into clear next steps without leaving their workflow.